Marisol runs IT for a regional logistics firm and has decided that one particular connector from the directory is not something her organization will use. She wants a standing record of that decision, tied to that connector alone.

Anthropic's beta organization API has a resource for this called a Connector Request Block. A Connector Request Block blocks one directory connector for the organization. Each block is identified by the connector's `directory_connector_id`, and all of them sit under one path:

```
/v1/organizations/connector_request_blocks
/v1/organizations/connector_request_blocks/{directory_connector_id}
```

The first path is used with `GET` to list the organization's blocks. The second addresses the block for a single connector: `GET` retrieves it, `POST` sets it, and `DELETE` removes it. If Marisol wants to block three connectors, she makes three separate calls, one per `directory_connector_id`.